**Q: How do I let our users hand CAPTCHAs to Claude? We're on Enterprise, and many of our people have custom roles.**

Sign in as an Owner or Primary Owner, go to **Organization settings > Capabilities**, and turn on **CAPTCHAs and other human checks**. If a list of roles opens, review the selected ones and click **Turn on**. These steps work on Team and Enterprise plans, where the setting is off by default.

Your custom roles need attention. On Enterprise plans, users with custom roles also need the capability of the same name, **CAPTCHAs and other human checks**, before they can select **Let Claude try** on a CAPTCHA. The setting isn't available to organizations that have enabled HIPAA.